All three Claude models passed, and now the product manager of a recipe app has no obvious way to pick one for her ingredient extractor. Claude Academy's Introduction to Evals course gives the rule: when every model clears the accuracy floor, the minimum eval score you require before using a model, choose on cost per completed task. It is built from two numbers. Run cost is the price of one model's pass through all the cases. Cost per completed task divides that run cost by the number of correct answers. She records each model's run cost, divides it by that model's count of correct answers rather than by the total number of cases, and takes the model with the lowest result. The rule applies once every model she is comparing has met the floor.